**Worked example: a product lawyer answers a question about an old review in Claude Cowork**

Mark, a product lawyer, uses the `/brief` skill from the Legal plugin in Claude Cowork. His morning is sorted before he starts, because a scheduled task runs `/brief` in daily mode on its own, reads his inbox, tracker, and chat, and leaves one short memo of what's due today, what's new, and what's urgent.

A product manager then asks him on Slack whether a feature change reopens a review he wrote in January. He has a few minutes and none of the context he had back then. The skill already knows where his reviews live, so his prompt carries only the question:

```
/brief does the feature change alter our conclusion on the January review?
```

A cited answer arrives in minutes. It is short and covers what he decided before, what's different now, and where the two don't line up. Each point links to the exact source it came from.

Mark is the one signing the reply, so he verifies first. He finds the parts of the January review that the brief lists as affected, clicks the citation on the claim he's relying on, and reads the source line to confirm it was quoted correctly. Only then does he make his call.

One more prompt can finish the work through connectors. With a messaging connector (Gmail, Slack), Claude drafts the reply in the tool it would be sent from. With a task-tracker connector (Jira, Linear, Asana), it posts the decision, links the source, and marks the ticket done. In Manual mode, Claude asks before sending or changing anything, unless that tool is set to Always allow.